An office technology coordinator at a law firm is writing a one-page guide to the add-ons that staff use with Claude. For each one she records the exact names of the tools it brings, and the next entry is the add-on for asking questions about Filevine case documents.

That add-on is the LOIS connector, from Filevine's legal AI assistant, LOIS. Its Claude marketplace listing at claude.com/marketplace/plugins/lois shows two tools:

```
ask_lois
handshake
```

She copies both names into her guide. Beside them she notes what the connector as a whole does: it lets a user ask about the documents in one Filevine matter from inside Claude and get an answer drawn from them. She adds that it is read only and that it requires a Filevine account with the LOIS product.